A freelance Node.js developer is wiring Zoom sign-in into a yoga studio's class portal. He knows he must send an unguessable value along with the login redirect, but he isn't sure how to make it or where to keep it.

That value is the OAuth `state` parameter, which guards against Cross-Site Request Forgery (CSRF). The Node.js example in the Zoom plugin, a partner-built Claude plugin in anthropics/knowledge-work-plugins, generates it from a cryptographically secure random source. It then stores the value server-side in the session, inside the `/auth` route:

```javascript
const crypto = require('crypto');

app.get('/auth', (req, res) => {
  const state = crypto.randomBytes(16).toString('hex');
  req.session.oauthState = state;
  // ...
});
```

Keeping it in `req.session.oauthState` lets the callback route later compare it with the value Zoom sends back.